`hooks/hooks.json`, at the root of a Claude Code plugin, holds the plugin's hooks, the actions that run automatically on lifecycle events. Its contents go under a top-level `"hooks"` key and use the same shape as the `hooks` object in `settings.json`, so a hook from your settings can be copied in unchanged. The plugin manifest also has a `hooks` key. It doesn't displace the file: hooks from both places load.